When it matters exactly which version of an agent a Claude Managed Agents (beta) session uses, the Java request should state the version next to the ID. The agent object returned at creation supplies the pair through `agent.id()` and `agent.version()`.

```java
var session = client.beta().sessions().create(SessionCreateParams.builder()
    .agent(BetaManagedAgentsAgentParams.builder()
        .id(agent.id())
        .version(agent.version())
        .build())
    .environmentId(environment.id())
    .build());
```

The typed class that bundles the two values is `BetaManagedAgentsAgentParams`, imported from `com.anthropic.models.beta.sessions`.